An engineering manager notices that a developer asked Claude in Slack for a bug fix, approved the resulting pull request himself, and merged it. The branch requires one review, and she had counted on that to bring in a second pair of eyes.

Pull requests that Claude Tag (Claude working in Slack channels, on Team and Enterprise plans) opens are authored by the Claude GitHub App. Required-review branch protection still demands a human approval, but GitHub blocks only the pull request's author from approving, so the person who asked is free to approve their own request. Under Legacy, the earlier Claude in Slack, the asker was the author, which is why one review used to be enough.

To make sure a second person reviews Claude Tag's work, she should require two approving reviews in the branch protection rule and dismiss stale approvals on new commits.